A business development lead at a robotics firm is reading a partner's NDA and stops at a sentence saying the partner's engineers may use whatever they happen to remember afterward. She wants to know whether her legal team tolerates that.

The sentence is a residuals clause, which lets the receiving party use information retained in unaided memory. The nda-review skill in the commercial-legal plugin of Anthropic's claude-for-legal GitHub repository treats its acceptability as a playbook question, meaning one settled by the team's recorded positions. The conditions matter too, for example narrow "unaided memory" wording versus broader scope covering notes or copies. The skill tells Claude to apply the position in `~/.claude/plugins/config/claude-for-legal/commercial-legal/CLAUDE.md`. If that playbook doesn't address residuals, Claude is told to ask.